**My `HTTPS_PROXY` URL has a login embedded in it. Does Claude Code's credential scrub cut that out? What about Git config passed through env vars?**

Neither is touched. With `CLAUDE_CODE_SUBPROCESS_ENV_SCRUB=1`, Claude Code removes credentials from the environments of subprocesses like Bash commands, hooks, and stdio MCP servers, yet `HTTP_PROXY` and `HTTPS_PROXY` stay as they are, username and password included. For sandboxed commands, the sandbox can set those two proxy variables itself.

The Git variables `GIT_CONFIG_COUNT`, `GIT_CONFIG_KEY_<n>` and `GIT_CONFIG_VALUE_<n>` also remain in place regardless of their contents. A secret stored in any of them is therefore still visible to a subprocess with the scrub on, so rely on narrow permission rules as well.